If the `ant` CLI still sees resources from the old workspace after a profile edit, the cause can be the token. Tokens from an interactive Claude Platform sign-in are scoped to a workspace when issued, and recording a different workspace in the profile config does not rebind them. This is how `ant profile set workspace_id` behaves: it stores the target, and a repeat `ant auth login` under the same profile produces the token for it.

```bash
ant auth login --profile analytics
```